**Design note: preparing tools and files for Managed Agents workflow threads**

*Context.* Our Claude Managed Agents (beta) agent has dynamic workflows turned on. It can write a workflow, a program that runs many agents in separate session threads, to process a batch of support tickets. One tool adds a summary row for each ticket.

**Decision 1: the summary tool must tolerate repeats.** A run can create more than one thread for the same piece of work, so the same ticket may be summarized twice. The tool will write by ticket number and replace an existing row, which makes a second call harmless.

**Decision 2: plan file names for a shared sandbox.** Every thread of a run works in the session's sandbox with the same files, and that covers the files of a memory store that the session mounts. We will ask for one output file per ticket. Conversation history is separate for each thread, so we won't assume that one agent has seen another's messages.

**Decision 3: configure access on the session agent.** Agents that the workflow defines, called inline agents, receive a subset of the session agent's tools, MCP servers, and skills. They get all of them, though the API doesn't promise it. Their tools keep their permission policies, and their MCP servers use the credentials that the session resolves.

**Decision 4: write no thread cleanup job.** The server archives each thread by the end of its run at the latest. It may do so earlier, once the thread returns its result or the run finishes with it. A thread that is still running or waiting on our client at that point is stopped first. Archived threads remain in the thread list with status `terminated`.